A backend developer sends agent events to a logging service so he can debug runs afterward. He maintains both a Python and a TypeScript agent, and neither should wait for the upload.

In the Claude Agent SDK, an async hook callback starts a background task and returns at once, and the agent proceeds without waiting. The optional `asyncTimeout` is a timeout in milliseconds for the background operation, so `30000` is 30 seconds. The logging function in each snippet is one he defines.

```python
import asyncio

async def async_hook(input_data, tool_use_id, context):
    asyncio.create_task(send_to_logging_service(input_data))
    return {"async_": True, "asyncTimeout": 30000}
```

```typescript
const asyncHook: HookCallback = async (input, toolUseID, { signal }) => {
  sendToLoggingService(input).catch(console.error);
  return { async: true, asyncTimeout: 30000 };
};
```

Python uses `async_` to avoid the reserved keyword. An async output can't block, modify, or inject context into the operation, so he uses it only for side effects like this logging.